**Example IDs in a Create RBAC Group response**

Create RBAC Group (`POST /v1/organizations/rbac_groups`) on the Claude API returns two kinds of ID in its example 200 response. The group's `id` is `rbac_group_012rppKaSVsmTo6NqRDXQXNF`, and the attached RBAC Role ID inside `role_ids` is `rbac_role_016J8xVtKpDq3Wy9ZmN2hR4s`. The endpoint is available to Claude Enterprise organizations only. The two fields look like this:

```json
{
  "id": "rbac_group_012rppKaSVsmTo6NqRDXQXNF",
  "role_ids": [
    "rbac_role_016J8xVtKpDq3Wy9ZmN2hR4s"
  ]
}
```